Predicting a stockout too early wastes a little carrying cost, but predicting it too late loses the sale and sometimes the customer. Buying 60 days of stock on the strength of a one-week spike buries cash. That reasoning, given in the inventory-planner skill of Anthropic's small-business plugin, leads to pessimistic stockout dates and sober reorder quantities. The dates therefore use `stockout_velocity`, the higher of the 7-day and 28-day daily sales rates, and the quantities use `sizing_velocity`, the 28-day rate. The skill states that this mismatch is intentional.